**Q: We've long had `userPluginMarketplacesEnabled` at `false`, which just blocks adding marketplaces, right? Why did users' plugins vanish after a Claude Desktop update?**

Only releases before Claude Desktop v2.16120.0 (2026-09-29) worked that way. That release made `false` hide marketplaces your organization did not provision in every tab and refuse installs and updates from them. Sessions the app starts then loaded plugins only from your organization's marketplaces, the organization plugins directory, the app's own uploads and the user's own skills folder.

On devices where the key was already `false`, plugins from marketplaces that users had added before stop loading once the app updates. Nothing is deleted: removing the key or setting it to `true` restores them.